An application can reach Claude in several ways and still get answers linked to exact document passages. Microsoft Foundry supports this, as do both Google Cloud offerings, Claude Models on Google Cloud (Google managed) and Claude Models on Google Cloud (Anthropic managed). So do Claude Platform on AWS, Amazon Bedrock (bedrock-runtime), Amazon Bedrock and the Claude API itself. On each of the seven, the Messages API provides the capability for all models under the name citations.